**My prompt already says "Do not wrap it in a code block." So I can pass Claude's SQL straight to the database, right?**

Clean it first. The Claude Cookbook notebook "How to make SQL queries with Claude" uses that exact instruction with `claude-opus-5-5` and still allows for the model adding a Markdown code fence anyway. A fence is the set of triple backticks around a code block. The notebook's Python `ask_claude` function strips it before the query is executed:

````python
return sql.removeprefix("```sql").removeprefix("```").removesuffix("```").strip()
````

In that line, `sql` is the text of Claude's response. The chain removes an opening fence labeled `sql`, then a plain opening fence, then a closing fence, and finally trims leftover whitespace.